A chat interface built on the Claude API may want to indicate what Claude is working on while it thinks, rather than display a summary of the reasoning. Thinking titles serve that purpose. They arrive only when you stream, and some blocks come without a title, so the interface has to handle their absence. Request them by setting `display` to `"titles"` in `thinking`. Because the feature is a beta, also send `thinking-display-titles-2026-12-01`.